After a busy month of buying and selling Indonesian shares, a restaurant owner wants a review based on what he really holds, rather than general market commentary. Because he keeps his records in Invezgo, the Invezgo connector for Claude can supply them. Its marketplace listing says the connector reads the user's portfolio, unrealized gain/loss, watchlists, trading journal and trade summary, so that Claude can analyze actual positions. Unrealized gain/loss refers to positions that are still open. Once he has signed in with OAuth, he can use the listing's sample prompt, "Summarize my portfolio performance". Access to his account is for reading only: the listing states that the connector never places orders, moves funds or changes the account. His Invezgo plan must be an active ADVANCE, PRIME, MAX or ELITE one.